`reply` is the tool that the Claude Code iMessage plugin exposes to the assistant for sending to a chat. It takes `chat_id`, which selects the chat, and `text`, the message body. An optional `files` parameter accepts absolute paths. The tool chunks text automatically, and any files are delivered as separate messages.